Oskar builds a study app for geology students. His wish list has four items: accept photos of rock samples, show where in the course notes an answer came from, give hard questions more reasoning, and handle the long notes that he resends with every request.

All four topics sit in one place on Claude Academy: the "Features of Claude" module of the course "Claude with Google Cloud's Vertex AI". Its lessons are Extended thinking, Image support, Citations, Prompt caching, Rules of prompt caching, and Prompt caching in action.

For the photos, Oskar takes Image support. For pointing back to the notes, he takes Citations, and for the hard questions, Extended thinking. His repeated notes lead him to prompt caching, which gets three lessons, one of them devoted to its rules. The module ends with a quiz on features of Claude.